Stitching drone photos into a vineyard map passes through several stages, and a farm-surveying company wants Claude to learn when each stage completes. The developer worries that any second reply to the tool call will be taken as the finished map.

Async tools on the Claude Messages API have a form for this, the progress update. After the call's first `tool_result` has been sent with `status: "running"`, the application sends a later `tool_result` for the same call and sets the status again:

```json
{ "type": "tool_result", "tool_use_id": "toolu_01", "content": "Photos aligned. Blending has started.", "status": "running" }
```

The `tool_use_id` names the original call, and the status keeps it open. Leaving the status out would make the block a final result, which ends the call. This needs a custom tool, the wait tool in `tools`, and Claude Opus 4.8 or a newer model.